The `web-fetch` subagent, which reads web pages on Claude's behalf in Claude Code, can be used by a session when you're signed in with a claude.ai account on Claude Code v2.1.287 or later. Some setups still leave it off, such as Amazon Bedrock or a session with `DISABLE_TELEMETRY` set. Without the subagent, Claude calls the WebFetch tool itself, and the page is read by the model that Claude Code uses for background tasks.